Session transcripts from the Compliance API carry user prompts, assistant text responses, and tool calls with their results. Two things are never part of them: thinking blocks and tool definitions. The omission is the same for both endpoint families, the local session endpoints (sessions on users' machines or in Claude add-ins) and the remote session endpoints (sessions in the cloud).